**Budget review is coming up, and we're thinking of adopting Message Threads on the Claude API. Is that cost-neutral? Also, will we be hand-rolling the requests?**

Don't assume it is neutral. Message Threads have an effect on price and on rate limits, so look at both when you build the estimate.

Caching is relevant to that estimate as well. Threads can be combined with `cache_control`, so a team that uses it today should review how `cache_control` applies on a thread.

On the second question, there are SDK helpers for Message Threads, provided by language. Look for the helper that matches the SDK language you use before writing your own handling of the `thread` field.